The Microsoft Learn MCP Server provides three tools, as shown on its Claude marketplace listing:

- `microsoft_docs_search`
- `microsoft_docs_fetch`
- `microsoft_code_sample_search`

The same listing says that the server allows a client to search through documentation, fetch a complete article, and search through code samples, all drawn from Microsoft's official documentation.